Marisol runs a four-person translation agency and has also been using Claude on her own to draft cover emails. She wants to pay for Claude but is unsure whether to buy one subscription for herself or something that the whole office can use.

The answer depends on who the subscription is for. The Claude Pro plan is a paid plan meant for individual consumers, so it suits Marisol if she is buying access for her own use. If her aim is to bring Claude to her colleagues as an organization, the Team and Enterprise plans are the ones to look at instead. To take Pro for herself, she signs in at claude.ai, opens Settings > Billing, clicks "Upgrade plan", and then clicks "Get Pro plan" on the upgrade page.